A Microsoft Foundry user who wants Claude to work with packaged instructions and resources needs a deployment hosted on Anthropic, as no other Foundry deployment type qualifies. That user also cannot download a skill version through `GET /v1/skills/{skill_id}/versions/{version}/content`, which Foundry does not support. Within those limits the feature is stable on Foundry. It is likewise stable on Claude Models on Google Cloud (Anthropic managed), on Claude Platform on AWS and on the Claude API. The feature in question is Agent Skills.